Before sitting down to configure his criminal defense clinic's new tools, a supervising attorney asks a colleague what will come up first so that he can prepare. He is using the legal-clinic plugin from Anthropic's claude-for-legal repository, whose cold-start-interview skill is the professor's one-time setup. The skill tells Claude to begin the professor interview with an opening stage called Part 0, which takes three steps in order:

1. a supervising-attorney role check;
2. ethical preconditions;
3. integration availability, covering Clio and document storage.

The role check has an immediate consequence: if the user isn't the supervising attorney, Claude is told to stop and redirect. He starts the interview by running `/legal-clinic:cold-start-interview`.